# Study notes: `speed` and per-message `effort` compared

Both settings are available on Claude Models on Google Cloud (Anthropic managed), but they differ in placement, status and model coverage.

**Placement.** Fast mode is requested with `speed: "fast"` on the Messages request. Per-message `effort` goes in the `output_config` of a system message.

**Status.** Per-message `effort` is in beta on all of its models. Fast mode on Claude Opus 5.5 needs no beta flag: the request is a plain one, and `fast-mode-2026-02-01` stays out of it.

```json
{ "speed": "fast" }
```

**Coverage.** Ten models take per-message `effort`. Three have confirmed fast mode in Messages API requests, and all three are among the ten.

| Model | Per-message `effort` | Fast mode in Messages |
|---|---|---|
| Claude Opus 5.5 | beta | yes |
| Claude Fable 5.2 | beta | yes |
| Claude Mythos 5.2 | beta | yes |
| Claude Opus 5 | beta | no |
| Claude Opus 5.6 | beta | unconfirmed |
| Claude Fable 5.1 | beta | unconfirmed |
| Claude Mythos 5.1 | beta | unconfirmed |
| Claude Sonnet 5.6 | beta | unconfirmed |
| Claude Sonnet 5.5 | beta | unconfirmed |
| Claude Haiku 5.5 | beta | unconfirmed |

**Two cases to memorize.** Claude Opus 5 does have fast mode, in both Messages and Managed Agents, but only on the Claude API and not on this platform. Claude Opus 4.6, absent from the table, answers `speed: "fast"` with a 400 here. Every model not named on this page has unconfirmed fast mode.

**Self-check.** A service on Claude Opus 5 uses per-message `effort` and wants fast mode without leaving this platform. Which Opus version is confirmed for both? Claude Opus 5.5.